**Passing Claude API access on to customers can come with a billing rule**

A company that hands Claude API access through to its own customers may find that only one kind of model request succeeds: a request billed, through the Linked billing beta, to a linked user profile with `access_type` set to `passthrough`. A user profile is the company's record for one customer. Requests that bill an `application` profile are refused with `linked_billing_required`, and so are requests that bill no profile. Anthropic sets this rule on some such organizations, not all, and calls them *limited to billing customers*.